Late in the afternoon, a graduate student in pharmacology watches one stage of her protocol draft stop with an error. She needs to leave soon and fears the earlier stages are gone.

She is using the full workflow of the clinical-trial-protocol-skill from the anthropics/life-sciences repository, and it has a set response for this. When a step fails, the skill tells Claude to ask the user whether to retry or exit, and to save the current state so the workflow can be resumed. She sees the error message from that step and the prompt:

```
Retry step? (Yes/No)
```

Answering Yes runs the step again. Answering No saves the state and exits. Progress is kept in files under `waypoints/`, so when she restarts the skill later it detects the finished steps and resumes from the next one.